**I'm building a dashboard for prompt cache hit rate on the Claude API. Is the cache diagnostics result a good hit/miss flag?**

Not by itself. Cache diagnostics compares the structure of two consecutive requests, and that comparison is independent of whether the prompt cache actually hit. The `diagnostics` field answers "did my request change, and where?" The question "was anything read from the cache?" belongs to `usage.cache_read_input_tokens`. Record both for each response and read them together: the usage figure shows when cache reads fall to zero, and the diagnostics result shows whether the model, system prompt, tools or message history diverged from the previous request. Getting a comparison requires sending `diagnostics` on every turn, with the prior response's `id` as `previous_message_id`.